A freelance analyst signed in to Claude Code with her Claude Console account and chose the route that creates no API key. Everything worked without further attention until one morning her requests began failing with an expired profile login error.

This is how the keyless Console sign-in, available in Claude Code v2.1.242 or later, reaches its end. The **Sign in with your Console account** route stores the OAuth token from the browser sign-in as an Anthropic profile. Claude Code refreshes that token automatically, which is why she never had to intervene, but only until the sign-in itself ends. After that point, requests fail with the expired profile login error until she signs in again.

To get back to work, she makes sure `ANTHROPIC_API_KEY` is unset, runs `/login`, chooses the Anthropic Console account, and picks **Sign in with your Console account** once more.